**I re-ran the srt profile grant and a path shows up as `staleAllow`. Sounds like sandboxed commands can still read it. Is that right?**

Yes, it is readable. In the Windows (alpha) profile read grant of Anthropic Sandbox Runtime (srt), `staleAllow` marks a path that an earlier run granted and that has since left the grant. The allow entry from that earlier run could not be removed, so the path still carries it and can be read through it. Such a path is not on the exclusion list. The warning that goes with it is `profile_stale_allow`. srt takes nothing else off an object that cannot be written, and it never touches a deny that is still wanted.